An old tutorial's sample code is the starting point for a library catalog assistant, and its developer, working in Go, has been told the project must speak Claude API version `2026-10-21`. She needs to know which SDK release to install and what to type in the import block.

Version 2.0.0 of the Anthropic Go SDK was the first release to use `2026-10-21`, so that is where support begins. An API version is the edition of the Claude API that a request runs under, and the SDK selects it according to its own major version. The v2 module path ends in `/v2`, and the library needs Go 1.25 or later.

```bash
go get github.com/anthropics/anthropic-sdk-go/v2
```

```go
import (
	"github.com/anthropics/anthropic-sdk-go/v2" // imported as anthropic
)
```

With that module installed, the assistant's calls run under API version `2026-10-21`.